A mobile fitness coach built on `claude-fable-5-1` shows the agent's notes in a fixed two-line banner. The developer has two worries: whether the notes always fit, and whether Claude loses detail in later turns because the notes look so brief.

These notes are progress updates (beta), written as `thinking` blocks before tool calls and returned with `display: "updates"` and the `thinking-display-updates-2026-08-18` beta. The returned text is a summary of Claude's note. It is normally a sentence or two, but code shouldn't depend on its length, so the banner needs to cope with longer text by wrapping or clipping on screen.

The detail isn't lost. When the app sends the `thinking` block back to the Claude API in the conversation, Claude gets the full note, even though the app only saw the summary.